`usage.iterations` reports the summarization call of a Claude API on-demand compaction request (beta header `compact-2026-09-04`) even when that request comes back without a summary. The call is billed in that case too. If no call could be made at all, the reported usage is zero. Alongside it, the response's `stop_reason` is simply the one that the summarization call ended with, such as `"max_tokens"` for a summary that was cut off or `"tool_use"` when the model called a tool.